A model call from a self-hosted Claude Managed Agents server to the Claude API contains more than the conversation so far. It also carries three identifiers: the ID of the session that the call belongs to, the ID of that session's agent, and the ID of that session's environment. The Claude API is the default inference provider, meaning the default destination for the server's model calls.